Dmitri runs onboarding workshops on Zoom and wants his assistant to handle the small groups while he presents, including swapping people around when a group is lopsided. The permissions table in the Zoom plugin's breakout rooms reference, part of anthropics/knowledge-work-plugins, shows how far that delegation goes. Both the host and co-hosts can create breakout rooms, open them, close them, assign participants and broadcast messages. Moving participants between rooms is the exception, because only the host can do it. Regular participants can do none of these things. Making the assistant a co-host therefore covers setup, initial assignment, announcements and closing, while any mid-session move from one room to another stays with Dmitri as host.